**Response shape of the `action_urls` call?**

*Writing types for `POST /v1/user_profiles/{id}/action_urls` on the Claude API. What fields come back, and should I model the token in the query string as its own field?*

Three fields come back: `type`, `url` and `expires_at`.

```json
{
  "type": "user_profile_action_url",
  "url": "https://portal.anthropic.com/enroll?enrollment_token=...",
  "expires_at": "2026-03-15T11:00:00Z"
}
```

`url` is the enrollment link that takes the end customer to Anthropic's Verification Portal, and `expires_at` is the time it stops working. Leave the token alone. The URL's format can change, so treat `url` as an opaque string: don't parse it, and don't assemble one by hand.